**Q: Isn't Typefully really meant for brand marketing teams? I'm a founder trying to grow a following and wonder whether it's aimed at me at all.**

Marketers are only one of three audiences named. The Typefully listing on Claude's marketplace describes the social media scheduler as "Purpose-built for founders building an audience, creators trying to post consistently, and marketers running brand accounts." Founders building an audience come first in that sentence, so your case is one the listing names directly. The second group is creators, described by their aim of posting consistently, and the third is marketers, described by their work on brand accounts. This characterization is the listing's own.